**Q: Git MCP server vs. GitHub MCP server: which one?**

Pick by where the work happens. Both are MCP (Model Context Protocol) servers that you can connect to a Claude Agent SDK agent.

The Git MCP server suits local Git operations on a repository. Its 13 tools let the agent examine commit history, check file changes, create branches and make commits.

The official GitHub MCP server is the choice for full GitHub platform integration. It offers over 100 tools covering issues, pull requests, CI/CD workflows and code security alerts, and it can automate GitHub workflows that would otherwise take multiple manual steps. In the Claude Cookbook's Python example, it needs a GitHub Personal Access Token and Docker running.

Summarizing recent commits in your checkout calls for the Git server; monitoring CI runs calls for the GitHub one.